Each time the sidebar of a genealogy research app renders, it pulls down a whole stored document from Claude just to measure its length and print "2.4 MB" next to the entry. The sidebar never displays the document itself.

The Files API in the Claude API TypeScript SDK has one method for facts about a file and another for the file's content. `client.files.retrieveMetadata(fileId)` returns fields such as `filename` and `size_bytes`. `client.files.download(fileId)` returns the actual content, through a response whose body is read separately.

```typescript
const id = "file_011CNha8iCJcU1wXNR6q4V8w";

// Sidebar label: metadata only
const meta = await client.files.retrieveMetadata(id);
console.log(meta.filename, meta.size_bytes);

// When the content is needed
const response = await client.files.download(id);
const content = Buffer.from(await response.arrayBuffer());
```

The sidebar should use the first call and leave the second for code that handles bytes. Both need SDK 0.119.0 or later, take no beta header, and are absent on Amazon Bedrock and Google Vertex AI.